**New Foundry** is a toggle that switches the Microsoft Foundry portal between two layouts, and the menus for working with Claude differ between them. Turned on, it places the catalog of Claude models under **Discover** > **Models** and your deployments under **Build** > **Models**. Turned off, you are in the classic layout: **Model catalog** in the left pane is where you find and deploy a model, and **Models + endpoints**, under **My assets**, lists deployments and their endpoint details.